**Questions from a planning meeting about MCP tunnels in Claude Enterprise**

*Does the tunnel require Kubernetes?*
No. The tunnel stack, meaning the software you deploy for an MCP tunnel in Claude Enterprise, has two deployment paths. Helm deploys it on Kubernetes, and Docker Compose deploys it on a Linux host.

*Will our choice change what we do before deploying?*
One step stays constant: verify the release first. Helm users and Docker Compose users follow an identical verification step.

*How old a version can we run?*
Anthropic's support begins at Helm chart 3.0.0 and covers later charts. The images belonging to those releases are supported as well.

*Could that floor move without warning?*
Anthropic gives notice before it raises the minimum supported version.

*Someone here created a tunnel in claude.ai a while ago. Does that matter?*
It matters if the tunnel is a research preview tunnel. Look at its page in claude.ai. A **Beta** badge, the words **Beta token**, or a missing **Connect tokens** section identifies one. In that case, start by reading the "Upgrading from research preview" guidance.

*Which algorithm does the tunnel's certificate authority use?*
In release 3.0.0, dated December 15, 2026, a certificate authority (CA) created by the stack's setup component used ECDSA P-384. The setup component ran from the proxy image, `tunnel-gateway`.